A newly hired engineering manager is taking stock of an agent that her predecessor set up. She wants to see what material gets attached each time it starts a session, and she wonders whether the listing will match what was originally entered.

The Anthropic Terraform provider's `anthropic_beta_deployment` data source has a read-only list called `resources` for this. A deployment is a configured instance of an agent, and `resources` holds the resources attached to sessions created from it. Entries come in three variants: `file`, `github_repository` and `memory_store`. The list echoes the input minus write-only credentials, so she will see what was configured but not those credentials. This configuration prints the inventory:

```hcl
data "anthropic_beta_deployment" "inherited" {
  deployment_id = var.deployment_id
}

output "attached_resources" {
  value = data.anthropic_beta_deployment.inherited.resources
}
```